A developer who wants to know which workspace a Claude API call landed in can find the answer in the response headers. Workspaces divide API usage inside an organization, and the API reports the one that the credential (an API key or an access token) resolved to as a value such as `wrkspc_01JwQvzr7rXLA5AGx3HKfFUJ`. The default workspace is reported the same way, by its own `wrkspc_` ID. The header with this value is named `anthropic-workspace-id`, and it accompanies the `request-id` and `anthropic-organization-id` headers.